Organizations that run Claude Code on Amazon Bedrock or Google Cloud got a control plane they can host themselves on June 29, 2026. On that date Anthropic announced the product and stated, "The gateway is available now." Its name is the Claude apps gateway, introduced under the full title Claude apps gateway for Amazon Bedrock and Google Cloud.